An elevator-repair helper app puts a long service manual into each Claude API request. Last week its developer reorganized the prompts hoping more of that text would be served from the cache, and now wants evidence without building a reporting script.

The figure already exists in the Claude Console. On the Usage page (platform.claude.com/spending/api-usage), the **Rate Limit - Input Tokens** chart includes the cache rate, defined as the percentage of input tokens read from the cache. Comparing it before and after the prompt change shows whether caching improved.

The same chart plots the hourly maximum uncached input tokens per minute against the current input tokens per minute limit. Caching also matters for ramp limits, which cap how fast token usage can grow: tokens read from the cache don't count toward them, while uncached input tokens and tokens written to the cache do.